**Once clients can modify MCP resources, how will caches and update notifications keep up?**

The MCP Filesystems Working Group charter includes this as one of its specification items, under change notification and caching. The group will specify how filesystem operations interact with four parts of MCP: the `notifications/resources/updated` notification, the time-to-live field `ttlMs`, the cache scope field `cacheScope`, and the `lastModified` annotation. The charter names these as the touchpoints without yet stating the rules, which would be set out in the Extensions Track SEPs the group produces for Resources.